# Three Claude prompts compared: M&A report, privacy policy, press release

Anthropic illustrates hallucination reduction for Claude with three prompts. A hallucination is model output that is factually incorrect or inconsistent with the given context.

| | M&A report | Privacy policy audit | Press release |
|---|---|---|---|
| Opening | "As our M&A advisor" | "As our Data Protection Officer" | A direct request to draft |
| Material | `<report>{{REPORT}}</report>` | `<policy>{{POLICY}}</policy>` | `<documents>{{DOCUMENTS}}</documents>` |
| Safeguard | Admitting uncertainty | Quotes before analysis | Quotes after drafting |

**Shared layout.** Each prompt sits entirely in the user message. The material arrives through a variable wrapped in tags, and grounding or verification instructions follow it. Two of the three begin by assigning Claude a role.

**Different answers to missing support.** The prompts diverge most in what Claude does when evidence is absent:

- The merger and acquisition (M&A) prompt supplies the sentence "I don't have enough information to confidently assess this." It applies in two cases, when Claude is unsure about any aspect and when the report lacks necessary information.
- The GDPR and CCPA audit has Claude extract exact quotes first, with "No relevant quotes found." as the fallback. Its second step asks for analysis that references the quotes by number and adds, "Only base your analysis on the extracted quotes."
- The press-release prompt confines the draft to "using only information from these product briefs and market reports". Afterward Claude seeks a direct quote for each claim, deletes the claims that lack one, and marks every deletion with empty [] brackets.

All three patterns reduce hallucinations significantly but not completely, so critical information still has to be validated.